**claude auth login --sso after an Okta email fix**

`claude auth login --sso` is the Claude Code CLI command that an affected person re-runs after an Okta SSO/SCIM email mismatch has been fixed. A Console organization adds the `--console` flag:

```
claude auth login --sso
claude auth login --console --sso
```

After logging in, the person should confirm that the email matches their provisioned seat. The mismatch applies to Enterprise plans and Console organizations that use SCIM provisioning.